**Q: I've written plenty of CLI tools but never an MCP server that runs locally inside a Claude Code plugin. What habits do I need to change?**

Logging is a main one. With a stdio Model Context Protocol (MCP) server, which Claude Code runs as a child process, stdout is reserved for the MCP protocol, so logs go to stderr. The plugin-dev mcp-integration reference lists this among its stdio best practices, along with these:

- Use absolute paths or `${CLAUDE_PLUGIN_ROOT}`, as in `"command": "${CLAUDE_PLUGIN_ROOT}/servers/my-server.js"`.
- Pass configuration through `args` or `env`, not through stdin.
- Handle server crashes gracefully.

For Python servers, it also advises setting `PYTHONUNBUFFERED`.